# Code review: per-attempt overrides in a Claude Fable 5 fallback call

The change under review adds server-side fallback, the beta Messages API feature (Claude API and Claude Platform on AWS) that retries turns blocked by Claude Fable 5's safety classifiers on Claude Opus 4.8. It uses the Anthropic Python SDK.

```python
from anthropic import Anthropic

client = Anthropic()

def chat_turn(messages):
    response = client.beta.messages.create(
        model="claude-fable-5",
        max_tokens=1024,
        messages=messages,
        betas=["server-side-fallback-2026-06-01"],
        fallbacks=[{"model": "claude-opus-4-8", "max_tokens": 8192,
                    "thinking": {"type": "disabled"}, "speed": "fast"}],
    )
    print("answered by claude-fable-5")
    return response
```

**Call structure: approved.** One `client.beta.messages.create` call is enough, because the server performs the retry on the next model.

**Overrides: change requested.** A `fallbacks` entry can set `max_tokens`, `thinking`, `output_config` and `speed`, and each applies to that attempt only, so the Claude Fable 5 attempt keeps its 1024-token limit. However, `speed` (like `output_config`) requires the same beta header as the matching top-level field, and `betas` holds only the fallback header. Add the header or drop `speed`. Also confirm that the merged request would be correctly formatted if sent directly to `claude-opus-4-8`.

**Log line: change requested.** The hardcoded name is wrong after a fallback. Print `response.model`, which names the model that eventually answered. For more detail, log `response.usage.iterations`. It has an entry of type `"message"` for the Claude Fable 5 attempt and one of type `"fallback_message"` for the fallback attempt, each listing `model`, `input_tokens`, `output_tokens`, `cache_read_input_tokens` and `cache_creation_input_tokens`.

**Missing refusal branch: change requested.** Callers should test `response.stop_reason == "refusal"`. With a chain configured, that value means the whole chain refused. It also appears when the fallback model could not be reached because of an exhausted rate limit or overload, in which case `stop_details.recommended_model` gives the model id to retry directly.